Unified conversations, meaning conversations in the new unified Claude experience, aren't checked against a Team plan's `availableModels` allowlist (from Claude Code server-managed settings) until they run in a remote Cowork session, for example to run code or work with files. A conversation that moves there on a model outside the list normally switches to a listed model with no notice. Once in the remote session, picking a model outside the list fails, normally with a message that starts with `Your organization's settings don't allow this model here`.